# Briefing: what the `study-plan` skill is sure of and what it flags

The Law Student plugin in Anthropic's anthropics/claude-for-legal repository has a `study-plan` skill for bar and exam scheduling. Its rule is that "A plan is opinion, not doctrine", and it instructs Claude to label each part of a plan by how reliable it is.

**Stated confidently: subject weightings.** These come from the student's own reported weak subjects and session history. The list being weighted is the syllabus for a class or, for the bar, the NCBE subject outline that matches the exam format, whether NextGen, traditional UBE or state-specific. The student may add or drop subjects. The weakest rank highest and receive more sessions, while the strongest rank lowest and are still reviewed, though not drilled heavily.

**Flagged as an estimate: time per topic.** Typical commercial prep-course weightings are the basis, so the figures are general guidance and the student's real pace will differ.

**Flagged as uncertain: high-yield topics in cram mode.** Cram mode, forced with `--cram`, ranks topics by MBE/MEE subject frequency across multiple years of bar exam releases. A claim that something is definitely on the exam must carry the tag `[UNCERTAIN — past frequency is not a prediction]`.

**Tested before use: weekly hours.** Once the student states a number, Claude must ask about job, family, commute and other commitments, and then call the load realistic, tight or unsustainable. Having target hours from the first-run cold-start interview does not excuse this step. When the check yields a lower figure, the plan adopts it and notes the adjustment in the plan's `confidence_flags` block.

**Recorded as an assumption: a declined check.** A student may refuse to share life context. The skill accepts that, and `confidence_flags` then states that the plan assumes the stated hours are sustainable and should be revisited at the end of week 2 if adherence is low.